# Troubleshooting Code sessions and SSH hosts in Claude Desktop after the October 2026 updates

**An interrupted SSH task did not pick up again.**
Claude Desktop v2.31226.0 (2026-10-08) changed Code sessions over SSH so that they stopped continuing an interrupted task on their own. Selecting the session in the sidebar resumed it. A stopped task showed a message with Try again, where earlier there had been nothing to press. If the host's sign-in expired while the app was closed and the task was dropped, the app now said so.

**Environment variables seem missing on "This computer".**
The same release moved environment variables onto saved environments, and "This computer" started clean. Existing machine-wide variables were copied into the environments created for the user. The session's Environment card showed which saved environment the session started from, so look there first.

**Claude's file tools cannot change a folder on the SSH host.**
In third-party (3P) deployments, check whether `allowedWorkspaceFolders` marks the folder `ro`. From v2.31226.0, the file tools in SSH sessions could no longer modify such a folder, matching local Code sessions.

**A folder marked `ro` was modified over SSH anyway.**
The restriction was not enforced on Windows hosts, nor on a host that had Claude Code managed settings of its own. Further limits were listed in the key's help text.

**It is unclear whether a host runs the configured sandbox.**
For third-party deployments, v2.26454.0 (2026-10-06) added an event sent to the OTLP (OpenTelemetry protocol) collector when an SSH host wasn't running the sandbox that the configuration asked for. Do not confuse it with `desktop_claude_ai_import`, an `info` event from the same release that was logged for each Claude.ai history import by sign-in or from a file, and that named the source organization for imports by the built-in Claude.ai sign-in.